Corrupted JSON-RPC messages in a C# Model Context Protocol (MCP) server that runs over standard I/O (STDIO) can come from ordinary console printing. Text that the program writes to stdout damages those messages, and the server stops working. The two calls to search the code for and remove are `Console.Write()` and `Console.WriteLine()`, both of which target stdout. Log output from such a server belongs on stderr or in files.

```csharp
// Both lines write to stdout and break a STDIO server
Console.Write("Fetching alerts");
Console.WriteLine("Done");
```